# How to feed an existing eval run to the built-in hillclimb adapter

The hillclimb eval report tooling includes a built-in adapter, the component that reads a run's files and produces the state from which `report.html` is rendered. Its entry point, `adapter.load()`, tolerates variation in on-disk input, so results often need little reshaping.

**Step 1: Check the case id in `results.jsonl`.** Any of three spellings works for the field that identifies a case: `prompt_id`, `id` or `case_id`. A harness that already writes one of them needs no renaming.

**Step 2: Decide whether to declare metrics.** Listing `metrics` in `_state.json` makes them explicit. Leaving them out is also allowed, in which case the adapter infers them by taking the union of the `grade` keys. If some rows are graded on one key and other rows on a second key, both keys become metrics.

**Step 3: Keep input and output separate in your mind.** The `hillclimb/v2` schema describes what the adapter *produces*. It is not a list of requirements for the files you hand in. In the produced `state.json`, `metrics` is required alongside `variants` and `examples`, even though `_state.json` may omit it.

**Step 4: Read the diagnostics.** `load()` returns `warnings`, `errors` and `trace_stats` in memory, and `build-report.mjs` prints them to stderr under `--check` only. Look for them there, since they are removed before `state.json` or `report.html` is written.